An onboarding checklist for a chess-coaching app says only "confirm AWS is ready for Claude". The newest developer has been confirming it by sending real requests and guessing at the failures, and she wants a quicker way to test each piece separately.

Two AWS CLI commands check a Claude Platform on AWS setup. The first verifies outbound web identity federation, the account setting that lets the gateway mint a JWT for Anthropic, and it also retrieves the account's issuer URL:

```bash
aws iam get-outbound-web-identity-federation-info
```

The second confirms that her AWS credentials work. These are the credentials used for SigV4 (Signature Version 4) request signing:

```bash
aws sts get-caller-identity
```

The first command covers the account setting and the second covers the caller's credentials, so she can replace the vague checklist line with these two checks.